**Code review: moving a Linux self-hosted runner to Claude Code 2.1.339**

The change under review updates a Claude Code self-hosted runner on Kubernetes to 2.1.339 (December 7, 2026). The runner starts with `--trust-workspace false`, mounts its config read-only from a ConfigMap, and uses a wrapper script that passes on a fixed list of variables. The diff has two parts:

```diff
# ConfigMap mount that holds the hook scripts
+ defaultMode: 0755

# variables passed on by the wrapper script
+ SESSION_INGRESS_URL
+ CLAUDE_RUNNER_API_BASE_URL
```

**Mount mode: approved.** Hook scripts in Kubernetes-mounted config need `defaultMode: 0755`.

**Wrapper list: incomplete.** The release required three names in a fixed list. `CLAUDE_CODE_RUNNER_FORWARDER_ORIGIN` is missing.

**Host settings: blocking.** `--trust-workspace false` had a breaking change, and this diff does not touch the host's `settings.json`. Before the update, that file should hold the allow rules, folders (full paths), sandbox hosts and model that sessions need.

**Mounted config: blocking.** How read-only ConfigMap or Secret config is read also changed in a breaking way. Please review its settings, rules, hooks and `env` before updating. If a step links or copies this config into sessions, confirm that it adds only absent files.

**Node limits: please verify.** The binaries became compiled ahead of time, and on Linux they need a stack limit of 540 KB or more (macOS has the same minimum). Startup on Linux may fail with `vm.overcommit_memory=2`, at some `ulimit -d` values below 7 GB, or as x64 under Rosetta with its cache on.

**Environment: minor.** The new binaries ignore `BUN_INSPECT` and most `BUN_OPTIONS` flags, so nothing should depend on them.